Claude Platform's long context prompting advice is a set of structuring techniques for prompts that hold large documents or data-rich inputs, meaning 20k+ tokens. At that size, a prompt needs careful structure to get the best results. The core layout rule is about order: long documents and inputs sit near the top of the prompt, and the query, instructions and examples come beneath them. This arrangement improves performance across all Claude models.